**Limiting what Claude reads for one group**

Clearing a default read permission under **Access** doesn't narrow reading, because Microsoft Entra grants every permission approved for the application. To restrict a single group in Claude for Government's Microsoft 365 connector, register a second Entra application approved for fewer permissions. Its **Client ID** goes on the group's card, with only the approved permissions selected. After the save, members restart Claude Desktop and choose **Connect** once more. Someone who belongs to a higher-priority group receives that group's settings instead, so look members up to verify which card they get.